The Task 1 research document of the initiating-coverage skill, in the equity-research plugin of Anthropic's financial-services GitHub repository, has four uses once it is complete. It can be read as a standalone company analysis. It is input to Task 2 (Financial Modeling), where it provides business context for projections. Task 4 (Chart Generation) also takes it as input, drawing data for company and competitive charts. Finally, it is the foundation for Task 5 (Report Assembly), which copies its Company 101 sections verbatim.